**We overwrite a report at the same URL daily, and users discuss it with Claude Opus 5.6 over several days. The URL string never changes. Safe?**

No. The prefix check on models with preserved thinking, Claude Opus 5.6 included, normally compares what you sent before each thinking block rather than what Claude read. Fetched content is the exception. For a file sent by URL, the API compares what it fetched, so a new report behind an unchanged URL counts as a change for the thinking that follows it. On the Claude API the same exception applies to an MCP tool list, which is why integrations using the MCP connector must also pin each server's tool list.